**Review comments on a draft team guide to Claude for Word**

A colleague drafted four tips for using Claude for Word, the Claude add-in for Microsoft Word. Each one needs a correction.

> "Claude only reads the body text."

It reads more than that. Claude reads the currently open document's text along with its comments, tracked changes, footnotes, tables, and bookmarks. It accesses only the document open in Word. Add a line telling people to follow the organization's data handling policies for highly sensitive or regulated data.

> "Downloaded templates are fine if the text looks normal."

Normal-looking text proves little. Prompt injection, meaning malicious instructions hidden in document content to trick Claude, can be placed in comments, tracked changes, headers, and footers as well as in text. Templates from the internet, counterparty files, and emailed files can all carry it, so the add-in should be used only with trusted documents.

> "The worst case is a bad edit."

Testing has identified more serious scenarios. Claude for Word can be manipulated to modify critical content like contract terms or financial figures. It can be manipulated to extract and share sensitive information by running web searches that contain it, or through file system access that exposes proprietary information. When allowed to act unsupervised, it can be led to perform destructive actions without verification.

> "Click through the confirmation prompts to save time."

Remove this tip. Claude for Word asks the user to confirm a risky operation before it runs, and each confirmation should be reviewed carefully, especially when the content came from an external source.